# How to keep the IP Counsel Plugin's practice profile current

The IP Counsel Plugin (`ip-legal`) in Anthropic's claude-for-legal repository is built around a practice profile. This is a plain-English document that describes a legal team's enforcement posture, portfolio and approval matrix, and it is stored here:

```
~/.claude/plugins/config/claude-for-legal/ip-legal/CLAUDE.md
```

**1. Populate the profile before anything else.** Each skill in the plugin opens the profile as its first step. A skill that finds placeholders in it halts and directs you to the setup interview:

```
/ip-legal:cold-start-interview
```

No generic fallback exists. The plugin's README gives the reason: "a generic IP posture is worse than no posture."

**2. Watch for notices about defaults.** The profile is not a static file, and it improves as the plugin is used. When an output relied on a default that you should tune, the skill that produced the output tells you.

**3. Make the change.** Three routes are available:

- Re-run setup.
- Open the profile file and edit it directly.
- Tell a skill to record a new position.

**4. Let the scheduled agent follow deadlines.** The `ip-renewal-watcher` agent runs on a schedule rather than on command. It tracks the portfolio register, which is the plugin's record of IP registrations, and it surfaces upcoming renewal deadlines at the cadence you choose. The default cadence is weekly.

The path shown above survives plugin updates. The `CLAUDE.md` that ships inside the plugin is only a template and is replaced at every upgrade, so direct edits belong in the copy at the config path.